**Comparing notes after a create conflict: which version counts?**

*Hit `409 plugin_name_taken` on a resent create, fetched the plugin, and we share one key across runs. I want to compare release notes, but with which version? The served one?*

In the Claude Platform Plugins API, use the version that the plugin's `latest_version_id` names. Read that version and compare its `release_notes` with the value that you uploaded in Create a plugin. This comparison supplements the `created_by` check whenever several runs share the key or the key's `api_key_id` is unknown. A `null` value, or any other reason you can't tell, means you treat the plugin as not yours. Before adopting it, also confirm that the plugin's `created_at` is not earlier than your first attempt, allowing for clock difference.